A harness (the code that drives a model) can check on a run asynchronously, for example with scheduled jobs, rather than block until the run ends. That restructuring is worth considering for teams moving to Claude Fable 5, whose autonomous runs may continue for hours and whose requests on hard tasks may take many minutes at higher effort. Client timeouts, streaming, and user-facing progress indicators need attention too, and the time to adjust them is ahead of the switch to Claude Fable 5.